In Claude Managed Agents, `EnvironmentWorker` handles memory stores (public beta) for sessions on a `self_hosted` environment. A memory store is a workspace-scoped set of small text documents kept across sessions. This SDK worker, which exists for Python, TypeScript and Go, downloads every attached store to `/mnt/memory/<store-name>/` and then reconciles the local copy with the store on an interval. The `ant` CLI worker does not mount stores. Self-hosted environments on Claude Platform on AWS or Claude Models on Google Cloud (Anthropic managed) do not offer memory stores.